A network engineer at an architecture firm opens the proxy logs a week after a pilot of Claude Desktop on third-party (3P). The app is configured with Google Cloud's Agent Platform, yet the laptops also contact Anthropic, and he wonders whether someone misconfigured them.

That traffic is the app's default behavior. Out of the box, Claude Desktop on 3P sends Anthropic a small amount of operational telemetry, made up of crash reports and product analytics, which Anthropic uses to diagnose issues and improve the product. The app also checks for updates and fetches the published model catalog. In Code sessions, Claude Code checks each domain that it fetches with Anthropic as well.

He can leave the defaults alone or turn connections off in managed configuration. The exceptions are `apt` updates on Linux, which are turned off on the device, and the model catalog in the Enterprise Admin Console, which stays on.